A true-crime documentary team drafts narration with Claude. One episode paused in the middle of a passage, the app sent the follow-up request, and that request ended in a refusal. The producer assumes the refused call was free and asks the developer to drop it from the episode's costs.

It should stay in. The app uses Resumable Messages, a beta Claude Platform feature for resuming paused turns. If a resuming request is refused after the API has begun to replay the incomplete block (the content left unfinished at the pause), the customer pays for the request's input and any new output.

The rates for a refusal partway through the response apply in this case, and they apply whatever the refusal category is. The developer's cost code needs no branch on category here.